**Q: How does the Claude Security plugin's attack surface analysis decide something is a real finding rather than an agent's hunch?**

It applies two tests. First, every finding in the attack surface analysis of the Claude Security plugin for Claude Code needs a recorded trace through the code. Second, another agent, which is not given that trace, tries to prove the finding wrong. Only the findings that this second agent confirms are reported as findings. The others are kept separate: those that the second agent refuted and those left unresolved are listed apart from the confirmed ones, so you can still see them without mistaking them for confirmed results.